**Q: What permission lets an app change how a Zoom whiteboard is shared?**

The endpoint is called "Update whiteboard share setting", and two OAuth scopes are listed for it: `whiteboard:update:share_setting` and `whiteboard:update:share_setting:admin`. Either one is given for that call in `granular-scopes.md`, the granular OAuth scopes reference in the oauth skill of the partner-built Zoom plugin, kept in Anthropic's knowledge-work-plugins repository. That reference matches Zoom API endpoints to their granular scopes, the specific permission strings an app uses. Updating the share setting is the only endpoint in its Whiteboard "Settings" table.